**The end date during a refusal**

The end date of an attestation, where it has one, is unaffected by a comment-related refusal on the Security posture page in claude.ai. A renewal that the page refuses leaves the date where it was. When the date arrives, the attestation ends, while Anthropic goes on storing both the attestation and its comment. The refusal itself does not end on that date.